**Actions in Auto mode aren't running for our Claude Desktop users, and the diagnostic report shows `no_verdict` with `server_unrecognized_result`. How do we get people unstuck?**

That reason means the session is unable to read the `safeguard_results` field, where the model provider returns its Auto mode verdicts through your LLM gateway. As a result, actions that need a review don't run. If Claude Code's built-in safety check hasn't ended yet (the end is February 16, 2027, at 18:00 UTC), turn off **Server-side Auto mode checks** for now so that the built-in check reviews actions. Then compare what the gateway returned to the client with the pass-through requirements. The field must arrive unchanged, in the `delta` object of the `message_delta` streaming event or at the top level of a non-streaming response.